# Code review: a Python parser for compliance activity records

This Python function flattens parsed JSON records from the Claude API's `GET /v1/compliance/activities` endpoint. It handles `anthropic_access`, which records an Anthropic employee accessing customer data, and `claude_artifact_commented`, which records comment activity on a published artifact.

```python
def flatten(a):
    if a.get("type") == "anthropic_access":
        res = a["resource_details"]
        assert res["type"] == "message"
        return {
            "resource": res["id"],
            "workspace": a["workspace_uuid"],
            "profile": a["user_profile_id"],
            "tamper_logged": a.get("transparency_log_leaf_index") is not None,
        }
    if a.get("type") == "claude_artifact_commented":
        return {"external": a["actor_outside_organization"]}
```

**`resource_details`.** The object can be missing or null, because some records do not name a resource. Remove the assertion as well: "message" (a Messages API request) is one example of `type`, more kinds will be added, and clients should accept any value.

**`workspace_uuid`.** This field is deprecated, so read `workspace_id` instead. It goes unset when the data is not attributed to a workspace. `user_profile_id` appears only for data created under a user profile, so direct indexing fails on other records.

**`tamper_logged`.** A leaf index in the tamper-evident transparency log is only an unverified lookup hint, never evidence of inclusion. Store the number, and verify the log's inclusion proof before calling the activity tamper-logged. Records from before or outside the log's coverage carry no index.

**`actor_outside_organization`.** It is true when the actor's organization differs from the artifact owner's. Older events omit it, and absence counts as false.

```python
def flatten(a):
    if a.get("type") == "anthropic_access":
        res = a.get("resource_details") or {}
        return {
            "resource_type": res.get("type"),
            "resource": res.get("id"),
            "workspace": a.get("workspace_id"),
            "profile": a.get("user_profile_id"),
            "leaf_index_hint": a.get("transparency_log_leaf_index"),
        }
    if a.get("type") == "claude_artifact_commented":
        return {"external": bool(a.get("actor_outside_organization"))}
```